A product designer keeps waiting on engineers for small fixes and rough prototypes. He asks his manager whether any large company has let people in roles like his use an AI coding tool themselves.

Atlassian has tried it. Anthropic's Atlassian case study says Claude Code is used heavily across Atlassian's engineering organization, and that a recent pilot extended it to non-technical teams. In that pilot, product managers and designers used Claude Code for three kinds of work: prototyping, committing small code changes and building custom internal apps. The designer's manager points out the difference in status between the two uses. Engineering use is described as heavy and ongoing, while use by product managers and designers is described as a pilot.